A small team maintains a bot that fixes failing unit tests in their repositories. It reads the test output, edits files and reruns the suite. They spent weeks refining its prompts on Claude Sonnet 4.6, and they have budgeted a full rewrite before trying the newer model.

That rewrite is probably not the place to begin. Claude Sonnet 5 performs well out of the box on existing Claude Sonnet 4.6 prompts, so the team can run their current prompts through the Claude API on Claude Sonnet 5 and look at the results first. The model also suits the job: coding and agentic tasks, meaning multistep work carried out with tools, are particular strengths of Claude Sonnet 5.

If something needs adjusting afterward, the behaviors that most often require tuning include response length, the effort level and thinking depth.